**Running an agent loop without hosting it**

Developers who want Claude to work through a task with tools, but don't want to host the loop on their own server, can hand that loop to Anthropic. They supply a one-time description of the agent and an environment for it, start a session, and then read the stream of events that comes back during the run. The Claude Platform feature for this is managed agents. Every API account has it turned on by default, with no access request to make first.